**Q: Is it true that `/math-proof:siege` deliberately has a worker try to break the lemma the judge is betting on?**

Yes, at specific points. In escalated rounds, from round ESC_ROUND on, the judge in the math-proof plugin's siege skill names a missing statement, the one unproved claim that its chain to the goal depends on. In the first round that statement is posed, and again whenever its wording has changed, one query of the wave tries to refute it exactly as stated instead of proving it. The worker can do this by an explicit construction, or by deriving from the statement something known to be false. Like the other queries aimed at the statement, this one is an attempt query whose first line is 'kind: attempt'.